**Questions and answers for teams leaving Claude Models on Google Cloud (Anthropic managed) for the Google-managed offering**

*What is the order of work?*
There are five steps. Confirm that the project and calling identity have access, install the SDK package containing the Vertex client, swap the import and client, review model IDs and unsupported features, and send a test request. Read about the Google-managed rate limits before production traffic moves.

*We use Go and Java. What replaces our clients?*
In Go, `vertex.WithGoogleAuth()` takes over from `googlecloud.NewClient()`. In Java, `VertexBackend` replaces `GoogleCloudBackend`.

*And for C#, PHP, Ruby, and Rust?*
C# code uses `AnthropicVertexClient` where it had `AnthropicGoogleCloudClient`. PHP moves from `Anthropic\GoogleCloud\Client` to `Anthropic\Vertex\Client`. Ruby changes `Anthropic::GoogleCloudClient` to `Anthropic::VertexClient`, and Rust changes `google_cloud::Client` to `vertex::Client`.

*Which tools and agent features should we search our code for?*
Look for the code execution, web fetch, and advisor server-side tools, none of which the Google-managed offering supports. Also look for Agent Skills, the MCP connector, programmatic tool calling, and Claude Managed Agents, which are unsupported as well. Web search is a supported tool, even though web fetch is not.

*Can our nightly job keep using batches?*
No. The Message Batches API isn't available on the Google-managed offering. The same is true of the Models API, Admin API, Compliance API, and Usage and Cost API.

*Do model IDs change?*
They change for models earlier than Claude 4.6, where `@` replaces the hyphen before the snapshot date, as in `claude-haiku-4-5@20251001`.